**Q: I ran Claude Sonnet 5.5 and Claude Opus 5.5 side by side, both "on defaults," and a colleague says they weren't at the same effort level. Is she right?**

She is. The default effort level depends on the model:

| Model | Default effort |
| --- | --- |
| Claude Haiku 5.5 | `medium` |
| Claude Sonnet 5.5 | `high` |
| Claude Opus 5.5 | `medium` |
| Claude Fable 5.1 | `high` |
| Claude Fable 5.2 | `high` (on the Messages API) |

Your run therefore compared Sonnet 5.5 at `high` with Opus 5.5 at `medium`. That tells you how each model behaves out of the box, but record the effort level beside every score and cost so that readers know which setting produced the number.